**Checking a prompt before real use**

A prompt template on an MCP server can go wrong in two ways: a parameter value may not land in the text as intended, or the returned list of messages may have a different structure than planned. Both can be checked before any real application relies on the prompt, by viewing the generated messages that would go to Claude. That view is available in the Prompts section of the MCP Inspector.